`stop_reason: "tool_use"` ends a Claude API response when the executor model calls one of your own client tools in the same turn as the advisor tool (beta). At that point the advisor call is still pending. Run your tools and return their `tool_result` blocks in the usual way. The pending advisor call then runs at the start of that next request, the one carrying your tool results.